A public library wants to improve its Claude-powered book recommendation bot against a fixed test set, and the branch manager needs a cost before saying yes. The developer's first figure was a hunch.

For an eval hill-climb (repeated rounds of changing the app and rerunning the eval), the estimate is built from real numbers in four steps:

1. Sum the `usage` fields across all cases in a recent results file, or in a small sample run if none exists. Include judge calls when a model does the grading.
2. Multiply by the provider's per-token prices. The result is the cost of one pass over the cases at one rep, meaning one run of each case.
3. Time a real pass end-to-end for wall-clock duration, then scale.
4. Add a rough allowance for each round's analysis turns, typically small beside the eval itself.